Zero cache reads, request after request, on Claude API calls built to share one prefix mean that the prefixes are not as identical as assumed. The symptom appears as `cache_read_input_tokens` equal to zero in each response's `usage` object. To track down the reason, capture the prompt as rendered for two requests and compare the bytes. What the comparison turns up is known in Claude prompt caching as a silent invalidator.